**In a Zoom Meeting SDK Web app, should I hook up my event handlers after the user has joined the meeting?**

No, they come at the very start. The Meeting SDK Web preflight runbook in the partner-built Zoom plugin for Claude gives this lifecycle order:

1. Initialize the SDK and register event handlers.
2. Authenticate the SDK session/token.
3. Join or start the meeting or webinar with role-appropriate credentials.
4. Handle in-meeting events and network/media state updates.

Handler registration shares the first step with initialization, so it precedes both authentication and the join or start call. The runbook asks you to confirm that your app follows this order before you begin deep debugging.